Starting a brand-new MCP (Model Context Protocol) client, Tunde copies an older project that gets an OAuth client ID automatically by registering with each authorization server. He wonders whether that is still the right foundation.

That pattern is Dynamic Client Registration, which MCP deprecated as of protocol version `2026-07-28` (PR #2858). New implementations should use Client ID Metadata Documents instead. With that mechanism, Tunde hosts a JSON metadata document at an HTTPS URL, such as `https://example.com/client.json`, and uses the URL as his `client_id`. The document needs at least `client_id`, `client_name` and `redirect_uris`, and its `client_id` value has to match the URL exactly.

The deprecation did not take the older option away. Dynamic Client Registration remains available for backwards compatibility with authorization servers that do not support Client ID Metadata Documents, so Tunde can keep it as a fallback for those servers.